Flower orders at a wholesale auction close at a fixed hour, and Marit's Claude-based agent has to compile bid suggestions before then. Her workaround so far is the word "hurry" in capital letters at the top of the prompt. She wants a documented way to make the clock part of what the agent works with, and she has been looking for a page about deadlines without finding one.

The guidance is on a Claude Platform page whose title points to money: Cost Optimization.

```
https://platform.claude.com/docs/en/about-claude/models/optimizing-for-cost-and-intelligence.md
```

Alongside its cost levers and budget controls, this page explains how to tell a Claude model that time matters and how to show the model the elapsed time. Marit can fetch the URL, which returns Markdown because it ends in `.md`, and apply that guidance in place of her capitalized reminder.